# Usage attribution in the VS Code Account & usage dialog (`/usage`)

The Account & usage dialog of Claude Code in VS Code, opened with `/usage`, gained usage attribution in version 2.1.174 (June 12, 2026). The attribution showed cache misses, long context and subagents, along with breakdowns per skill, per agent, per plugin and per MCP (Model Context Protocol). The figures covered one of two windows: the last 24 hours or the last 7 days. This addition was specific to VS Code.